A backend engineer prototypes a data-cleaning script in Claude Code, then ports the same task to a service that calls the Messages API. She never specified how hard the model should work in either place, and she wonders whether the two start from different settings.

With Claude Opus 4.8 they start from the same one. The relevant setting is the `effort` parameter, which governs how much effort Claude puts into a response. For Claude Opus 4.8 it defaults to `high` on every surface, and Anthropic names Claude Code and the Messages API among them.

Because she left `effort` unset in both, her terminal session and her API calls to `claude-opus-4-8` each run at `high`. The default is one difference she can rule out when comparing results.